**Activity types for changes to OIDC federation rules**

`platform_federation_rule_updated` and `platform_federation_rule_archived` in Anthropic's Compliance API feed (`GET /v1/compliance/activities`) record that an OIDC federation rule was updated or archived. A federation rule allows tokens from a federation issuer to authenticate as a service account, a user or an OAuth app. Two further types concern workspaces: `platform_federation_rule_workspace_added` means that a rule was enabled for a workspace, and `platform_federation_rule_workspace_removed` means that it was disabled for one.